Some automation jobs never leave webpages: Claude only has to move between pages, read their contents, and interact with them. Claude's computer use tool provides control of a desktop through screenshots, mouse, and keyboard, but another Claude Platform tool matches browser-only work more closely. That one is the browser use tool, and it operates in your own browser environment.